The pods have vanished, and a radio station's developer is ready to close the ticket on Claude's old connection to the broadcast scheduler. He scaled the deployment to zero, waited for the pods to be deleted, and skipped `helm uninstall` because the install is managed by Argo CD.

The stop step of removing an MCP tunnel in Claude Enterprise isn't complete yet. Without `helm uninstall`, one more action finishes it, and that action comes only when the pods are gone:

- **Argo CD:** delete this install's Application.
- **`kubectl apply`, including Kustomize:** delete the resources in this install's manifests from the cluster.

The developer deletes the Application. He repeats the stop on any other install of the tunnel stack, and then asks an Owner or Primary Owner to revoke the tokens and archive the tunnel.